A construction firm's monitoring tool looks up the network activity of each agent session. It starts getting `400` errors after an upgrade, and a developer proposes adding the missing header value once, in the shared client's defaults.

The value belongs on individual requests instead. Self-hosted Claude Managed Agents 0.20.0 put four reads under `/cma-server/` behind another beta, `self-hosted-2026-12-01`:

* `sessions/{id}/egress`
* `sessions/{id}/sandbox`
* `admin/model_requests/{message_id}`
* `environments/{id}/sandbox_options`

Each request to one of these routes needs that value added to its `anthropic-beta` header, and returns `400` without it:

```
anthropic-beta: self-hosted-2026-12-01
```

Leave the client's defaults unchanged. Timing depends on the starting release: a deployment on 0.18.0 makes the change before the maintenance window, while one on 0.17.0 or earlier adds the value after the upgrade.